`tres-upload-tx-header-validation`, a skill in the TRES Finance plugin for Claude Code, lists trigger phrases in its description, meaning the kinds of request it is intended for. They include "fix my CSV headers", "bulk transaction upload failed", "missing required columns", "validate TRES upload CSV" and "transaction CSV template headers". The skill concerns the header row of TRES Finance bulk transaction upload files.